**SEO & GEO & AEO Optimizer - Automations.app: An Overview**

Among the plugins on the claude.com marketplace is one named "SEO & GEO & AEO Optimizer - Automations.app". It provides 19 skills, and its listing names four areas that they serve: technical SEO, GEO, AEO and AI search readiness. In general usage, SEO stands for search engine optimization, GEO for generative engine optimization and AEO for answer engine optimization.

The listing suggests an order of work. A user first gets a free website audit at https://automations.app/seo-optimizer/ and then turns to the 19 skills.

The tasks that the listing describes can be read as two groups. The first is a set of checks on the website itself. According to the listing, the plugin examines six things: robots.txt, sitemaps, indexing, canonicals, site speed and schema. These are technical properties of a site; robots.txt, for example, is the file that gives instructions to web crawlers, and a sitemap is a list of a site's pages.

The second group concerns links and content. The listing says that the plugin audits backlinks, which are links pointing to a site from other sites, and improves internal links, which join pages within the same site. It also credits the plugin with planning content, drafting article briefs, and writing answers that it describes as "concise, source-backed".